**Edge limit and visual token limit in Claude image resizing**

The edge limit and the visual token limit are the two constraints Claude applies to images on the Claude API. The edge limit caps the length of each side, and the visual token limit caps the image's token cost, counted as one token per 28×28 pixel patch. Claude resizes to the largest size that keeps the aspect ratio and satisfies both. The values depend on the model's resolution tier.

| Tier | Maximum edge | Visual tokens |
|---|---|---|
| Standard | 1,568 px | 1,568 |
| High-resolution | 2,576 px | 4,784 |